**Can I use fast mode when Claude Code is running remotely instead of on my laptop?**

Yes, as of Claude Code 2.1.271. That release added fast mode to Claude Code Remote sessions, which covers both cloud sessions and sessions on self-hosted runners. It can take effect in two ways: the host's fast-mode setting applies to the session, or you type `/fast` inside the session. Both routes carry the same condition, which is that your organization has to allow fast mode. If you type `/fast` in a remote session and it doesn't apply, your organization's permission is the condition to check.